Classic scopes and granular scopes are the two types of Zoom OAuth scope described by the zoom-oauth skill in the partner-built Zoom plugin (anthropics/knowledge-work-plugins). A scope sets what access an app's token has. Classic scopes are the legacy type, with user, admin and master levels, and they are meant for apps that were created previously. Granular scopes are the new, fine-grained type for new apps, and they can be marked optional.